**When Zoom changes call for another look at the Scribe guidance**

If Zoom's quickstart sample alters how it handles webhooks or uploads, the guidance built on it needs re-review. The same applies when the AI Services docs rename Build/API credentials once more, or when `api-hub/ai-services/methods/endpoints.json` changes. Any one of these three events is a stated reason to re-review the Scribe skill, the part of the partner-built Zoom plugin for Claude that deals with Zoom's Scribe transcription service. The plugin lives in the anthropics/knowledge-work-plugins repository on GitHub.